At a public aquarium, the life-support system and the ticketing system were built by different teams, and each has an operation called `get_status`. One assistant is supposed to report on both.

In Claude Managed Agents (beta), a custom tool's `name` must be unique within the agent. When a self-hosted sandbox worker wraps two MCP (Model Context Protocol) servers, the SDK's MCP helpers keep each server's names, so both tools would arrive as `get_status` and collide.

Write the wrapper yourself. Give it a prefixed name and have it call the server's original tool name:

| Name on the agent | What the wrapper calls |
| --- | --- |
| `tanks_get_status` | `get_status` on the life-support server |
| `tickets_get_status` | `get_status` on the ticketing server |

Neither server needs to change. Avoid `mcp__` and `ant__` as prefixes, since both are reserved, and register the same prefixed names with the worker that you declare on the agent.